**Q: A colleague told me that 70% is enough to get through the quiz at the end of Claude Academy's AI Fluency for educators course. Is that right?**

No, 70% falls short. The final quiz of AI Fluency for educators requires a score of 80% or higher to pass. Exactly 80% meets the requirement, and anything below it does not. The threshold matters because the completion badge depends on it: Claude Academy adds the badge to your account once you pass the quiz. The quiz has 6 questions on the 4D Framework and its application to course design, learning objectives, assessments and learning materials developed with AI.